**Total beginner question: an old tutorial has me picking a number of tokens for Claude to reason with, and a newer one only talks about "effort". Are they describing one feature?**

They describe two separate mechanisms. The old tutorial covers extended thinking, the manual mode on earlier Claude models, where you set the thinking budget yourself with `budget_tokens`.

The newer one covers adaptive thinking. Here the model makes its own decision about how much to think, and the effort parameter is how you steer that amount. Claude Opus 4.7 uses adaptive thinking, with effort defaulting to `high` on the Claude API. Follow the tutorial that matches your model: effort for an adaptive model such as Claude Opus 4.7, and `budget_tokens` for extended thinking on earlier models.